A biology graduate student has inherited a lab's Python analysis code. An import fails to resolve, she cannot tell which files call a certain helper, and she wonders which part of her newly added plugin is meant for such questions.

In the MSApps Python LSP plugin from the Claude marketplace, that part is a skill named python-lsp. Its description instructs Claude to use the skill whenever Claude needs semantic intelligence on Python source, meaning information about what the code means. The cases it lists are type errors, import resolution, go-to-definition, find-references and hover type information. Her broken import falls under import resolution, and her search for callers falls under find-references. The description also lists trigger phrases, one of which is "Python LSP", so she can include those words in her request.